**I'm new to this. One of my Claude API speed changes was only timed on a single request and never ran on our eval. Where does it get a quality check before the search wraps up?**

In the removal passes, if no combination (a set of changes switched on together) has carried it. Those passes take each kept change out of a result once, and they also work in the other direction: each change that hasn't yet met the eval is added once, and so is each change that was left out of the combinations.

An addition that helps goes into the result. Since that produces a new result, the check is then repeated on it, one time.